**Branches in the conditional workflow pattern**

With the conditional workflow pattern, an Agent Skill on Claude Platform leads Claude through decision points. Step one identifies the type of task, and each type points to its own branch of steps. A document modification Skill illustrates it:

```markdown
## Document modification workflow

1. Determine the modification type:

   **Creating new content?** → Follow "Creation workflow" below
   **Editing existing content?** → Follow "Editing workflow" below

2. Creation workflow:
   - Use docx-js library
   - Build document from scratch
   - Export to .docx format

3. Editing workflow:
   - Unpack existing document
   - Modify XML directly
   - Validate after each change
   - Repack when complete
```